**Q: A Python dictionary is already JSON, right? I was going to paste my sample arguments straight into a schema generator for my Claude tool on Amazon Bedrock.**

A: They look alike, but you need to convert the dictionary to proper JSON first. The main difference is the boolean: Python's `True` becomes JSON's lowercase `true`. A sample dictionary of keyword arguments in Python might be:

```python
{"ids": [1], "profile": {"active": True}, "primary_id": "abc", "value": 20}
```

The JSON version keeps the same values and changes only `active`:

```json
{"ids": [1], "profile": {"active": true}, "primary_id": "abc", "value": 20}
```

That JSON is what you paste into an online JSON to JSON Schema converter to generate the schema that describes your function's arguments to Claude.